Claude Platform on AWS serves the beta List Workspaces endpoint at `https://aws-external-anthropic.$AWS_REGION.api.aws/v1/organizations/workspaces`. The example request is signed with AWS SigV4 through curl's `--aws-sigv4` option, using the service name `aws-external-anthropic` and the access key pair given in `--user`. It also sends the session token in `x-amz-security-token` and a Workspace ID in `anthropic-workspace-id`.

```bash
curl https://aws-external-anthropic.$AWS_REGION.api.aws/v1/organizations/workspaces \
    -H 'anthropic-version: 2026-10-21' \
    --aws-sigv4 "aws:amz:$AWS_REGION:aws-external-anthropic" \
    --user "$AWS_ACCESS_KEY_ID:$AWS_SECRET_ACCESS_KEY" \
    -H "x-amz-security-token: $AWS_SESSION_TOKEN" \
    -H "anthropic-workspace-id: $ANTHROPIC_AWS_WORKSPACE_ID"
```